**Q: In the Picking the Right Model tau2-bench sweep, Haiku gets fewer configurations than Sonnet and Opus because it can't take the same settings. Have I got that right?**

Yes. A cell is one combination of model, thinking and effort. According to the eval-audit-and-sweep skill's tau2-bench reference, `claude-haiku-4-5` rejects `adaptive` thinking and has no `effort` parameter, so it gets 2 cells: thinking off, and thinking on as `{"type":"enabled","budget_tokens":4096}`. `claude-sonnet-4-6` and `claude-opus-4-7` take both, so each gets 6 cells: thinking off or `{"type":"adaptive"}`, crossed with `low`, `medium` and `high` effort.

```python
CELLS = []
# Haiku: 2 cells (no effort axis; "on" uses budget_tokens, not adaptive)
for thinking_label, thinking_json in [("toff", ""), ("ton", '{"type":"enabled","budget_tokens":4096}')]:
    CELLS.append({"model": "claude-haiku-4-5", "thinking_label": thinking_label,
                  "thinking_json": thinking_json, "effort": ""})
# Sonnet and Opus: 6 cells each
for model in ["claude-sonnet-4-6", "claude-opus-4-7"]:
    for thinking_label, thinking_json in [("toff", ""), ("ton", '{"type":"adaptive"}')]:
        for effort in ["low", "medium", "high"]:
            CELLS.append({"model": model, "thinking_label": thinking_label,
                          "thinking_json": thinking_json, "effort": effort})
```